`input_json_delta` is the delta type that carries a tool call's input in a Claude Messages API stream. It appears inside `content_block_delta` events, and its `partial_json` field holds a string fragment that can be empty or can break in the middle of a word. One `get_weather` call sent these six values in order, shown as JSON strings:

```text
""
"{\"location\":"
" \"San"
" Francisc"
"o,"
" CA\"}"
```

Concatenating them gives the full input, `{"location": "San Francisco, CA"}`.